**Writing a teardown script for test data in Claude Managed Agents. Which resources can really be deleted, as opposed to archived?**

Environments, sessions, vaults and memory stores give you both options. In Python and TypeScript, `client.beta.environments`, `client.beta.sessions`, `client.beta.vaults` and `client.beta.memory_stores` each offer the same six beta methods: `create`, `retrieve`, `update`, `list`, `delete` and `archive`.

Go exposes the set as `New`, `Get`, `Update`, `List`, `Delete` and `Archive` on `Environments`, `Sessions`, `Vaults` and `MemoryStores`, under `client.Beta`.

Your script cannot treat every resource that way. Agents and session threads have `archive` but no delete, and archiving an agent is permanent. Session resources and individual memories are the opposite case: they offer `delete` and no archive.